**Worked Example: The Zoom Video SDK on a Page with No Bundler**

A developer wants Zoom Video SDK video on a plain web page and writes the app code in a `<script type="module">` block. The `build-zoom-video-sdk-app` skill in the Zoom plugin of Anthropic's knowledge-work-plugins repository covers each step.

First comes hosting. The skill warns that ad blockers block `source.zoom.us`, so the developer downloads the CDN build and serves it locally.

```bash
curl "https://source.zoom.us/videosdk/zoom-video-1.12.0.min.js" -o js/zoom-video-sdk.min.js
```

```html
<script src="js/zoom-video-sdk.min.js"></script>
```

Next is timing. With a module script and the CDN build, the SDK may not be loaded yet when the module runs. The skill's `waitForSDK()` helper checks every 100 ms and gives up after a default of 10,000 ms.

```javascript
function waitForSDK(timeout = 10000) {
  return new Promise((resolve, reject) => {
    if (typeof WebVideoSDK !== 'undefined') {
      resolve();
      return;
    }
    const start = Date.now();
    const check = setInterval(() => {
      if (typeof WebVideoSDK !== 'undefined') {
        clearInterval(check);
        resolve();
      } else if (Date.now() - start > timeout) {
        clearInterval(check);
        reject(new Error('SDK failed to load'));
      }
    }, 100);
  });
}
```

The helper looks for `WebVideoSDK` because the CDN build exports that global rather than `ZoomVideo`, and the code must take its `.default` property. The remaining calls keep the SDK's strict lifecycle order of create, initialize, join, get stream and start media, since the skill warns that violating the order causes silent failures.

```javascript
await waitForSDK();
const ZoomVideo = WebVideoSDK.default;
const client = ZoomVideo.createClient();
await client.init('en-US', 'Global', { patchJsMedia: true });
await client.join(topic, signature, userName, password);
const stream = client.getMediaStream();
await stream.startVideo();
await stream.startAudio();
```